**Three ways to integrate Zoom Contact Center on the web: a comparison**

Anthropic's knowledge-work-plugins GitHub repository includes a partner-built Zoom plugin, a Claude plugin for planning, building and debugging Zoom integrations. One of its skills, `contact-center/web`, covers the Zoom Contact Center SDK for Web. The skill is meant for web chat, video and campaign embeds, for engagement event handling, for app-context integrations, and for Smart Embed postMessage workflows.

The skill divides web integrations into three modes, each with its own mechanism.

| Mode | Mechanism named by the skill |
|---|---|
| Contact Center App in the Zoom client | Zoom Apps SDK engagement APIs and events |
| External website embed | Campaign SDK and web scripts (the `zoomCampaignSdk` pattern), or the video client initialization pattern |
| Smart Embed | An iframe plus a `postMessage` event contract |

In the first mode, the integration is an app that runs inside the Zoom client. According to the skill, such an app works through the engagement APIs and events of the Zoom Apps SDK.

The second mode places Zoom Contact Center in an external website, and it is the only one of the three for which the skill lists two patterns. One uses the Campaign SDK and web scripts, which the skill calls the `zoomCampaignSdk` pattern. The other is the video client initialization pattern.

Smart Embed, the third mode, is described by two parts that work together: an iframe, and a contract for events that is based on `postMessage`.